Signing in to one of a company's individual Claude organizations requires being added to it as a user, even for the people who run the company's console at admin.claude.com. What those people can do across child organizations is audit configuration and view compliance data, using the API. This is how the parent organization owner and parent organization admin roles work in Claude centralized management (beta, Enterprise plans): holding either role grants neither membership in a child organization nor sign-in to it.